A Python script that needs a picture of weekly signups from a chart-drawing Model Context Protocol (MCP) server can get it without running an MCP client. The request below goes to `claude-opus-5-6`; the URL and token are placeholders to replace. Any image the server returns goes to Claude ahead of inspection by the script and may carry text meant to steer the model, so use only a trusted server.

```python
import anthropic

client = anthropic.Anthropic()

response = client.beta.messages.create(
    model="claude-opus-5-6",
    max_tokens=4096,
    betas=["mcp-client-2026-11-21"],
    mcp_servers=[
        {
            "type": "url",
            "url": "https://example-server.modelcontextprotocol.io/sse",
            "name": "example-mcp",
            "authorization_token": "YOUR_TOKEN",
        }
    ],
    tools=[{"type": "mcp_toolset", "mcp_server_name": "example-mcp"}],
    messages=[{"role": "user", "content": "Chart our signups by week."}],
)
```

This is the MCP connector (beta) in the Messages API, with images enabled by `mcp-client-2026-11-21`.